Human agents are brought in only when necessary, while a variety of customer service inquiries are handled by AI in the chat. Anthropic's customer case study describes this arrangement as one of several capabilities that Claude powers for Latin American consumers on messaging apps. It is the customer support function of Zapia, the assistant launched by the startup BrainLogic.